**With the cwc-long-running-agents conventions, Claude reads its progress note and then jumps straight into coding, right?**

No, two checks come first. Once Claude has read `PROGRESS.md`, the handoff note from the previous session, the example CLAUDE.md in Anthropic's anthropics/cwc-long-running-agents repository has it look at what was just committed:

```bash
git log --oneline -10
```

Claude then runs the project's smoke test once, or `npm run build` / `npm test`. The stated purpose of that run is to know that the session is "starting from a working tree, not a broken handoff".